**Building a detector nobody needs to build**

A code review bot company is moving to the arrangement where Claude's sealed records land in its own bucket. Told that "our team handles safety review now," a developer begins sketching a job that scans the bucket for suspicious prompts.

That job can't work. Under Enterprise Frontier Safeguards (EFS), in beta on Claude Platform, the team can't read Sealed Safety Data even in its own bucket. Automated safety monitoring, run by Anthropic, finds the flagged cases, called Safety Cases, and Anthropic sends them.

Reviewing is the organization's part, and it has three steps: receive each Safety Case, investigate it and respond to it. Anthropic Human Review is always off with EFS, so people at the organization do this work instead of reviewers at Anthropic. The developer's effort belongs in assigning owners for those three steps.